A made-up inventory case shows what interleaved thinking, Claude's reasoning between tool calls on Claude Platform, can change. A user asks whether product MUG-7 will sell out before a reorder lands. Tools report a stock of 140, weekly sales of 20, 35, and 61, and a supplier lead time of 2 weeks. In the illustration, thinking only once leads to the answer that stock should last. With interleaved thinking, Claude notes after the first result that sales are climbing, so an average would be too low, and it answers that a sellout in the second week is likely.